Linked billing, the beta feature through which Anthropic bills a customer directly for Claude usage in a partner's product, is set up starting from that product. The customer chooses to link its Claude organization, signs in to Claude, sets a monthly spend limit if it wants one, and approves the link. The person approving needs the Admin or Billing role, and the approval is given once for the organization.